**Q: I assumed that once PR Steward gets the checks green it approves the PR and merges it. Is that how it finishes?**

That assumption is mistaken. PR Steward, the Claude Ship agent that pushes commits to address failing checks, merge conflicts, and review comments, is designed not to approve or merge pull requests. Its part is the fixes. To make sure that the right people sign off first, set up GitHub branch protection so it requires the approvals you want before anything merges. In Claude Ship, your settings and your GitHub branch rules decide what merges. PR Steward is in public beta and is available to organizations on Team and Enterprise plans.